Some keys that call the Plugins API for Claude Enterprise organizations must always state which organization they are reading, while others never have to when reading their own. The difference is whether the key has an organization of its own. If it does, a `GET` request that names no target returns data from the organization the key was created in. If it does not, each request has to supply the target's ID through the query parameter `organization_id`.